A window-cleaning dispatch app shows customers a blank reply when they ask whether conditions suit a booking. The assistant, on `claude-opus-5-6`, did locate the app's `get_weather` function on demand, and the developer assumed that whatever found the function would also execute it.

Claude Platform's tool search tool discovers tools, and running them remains the application's job. When the search surfaces a deferred tool (one marked `defer_loading: true`) and Claude calls it, the response ends with `stop_reason: "tool_use"`. That value signals that the app has work to do.

The fix is the usual tool call handling. The app checks for `stop_reason: "tool_use"`, runs `get_weather` itself with the input from Claude's call, and replies with a `tool_result` that carries the output. A tool found through search is handled like any other tool call at this stage.